Before a furniture shop's staff start using a new add-on with Claude, the office manager, Dmitri, keeps a short record of what it contains and which outside site it talks to. A sales assistant has asked for a tool that lays out rooms from above, so Dmitri needs two things for his record: the parts and the destination.

The tool is Interior Design AI, a plugin in the Claude marketplace, and its "What's included" list shows two items. The first is a connector, the part that links to an outside service. It is called Interior Design AI Megascenes and connects to megascenes.com. The second is a skill named `room-plan-composition-megascenes`, meant for use when a person wants a finished top-down room plan. Dmitri writes down both names and the one site, megascenes.com. The listing also says that plans are saved in the user's MegaScenes library.